**Briefing: training, using and storing an scVI model**

*Where this comes from.* The bio-research plugin in Anthropic's GitHub repository anthropics/knowledge-work-plugins ships a scvi-tools skill. One of that skill's reference files, `scrna_integration.md`, deals with integrating single-cell RNA-seq datasets and correcting batch effects, using unsupervised scVI or semi-supervised scANVI, which draws on cell type labels. This briefing covers the later stages of the scVI workflow, once the data object `adata` is registered and `model` has been created.

*Training.* The reference calls `model.train(max_epochs=200, early_stopping=True, early_stopping_patience=10, batch_size=128)`. That means at most 200 epochs, early stopping with a patience of 10, and training batches of 128. The training history is then drawn with `model.history["elbo_train"].plot()`.

*The integrated representation.* The model's latent representation is written into the data object with `adata.obsm["X_scVI"] = model.get_latent_representation()`. Clustering and visualization build on it in three scanpy calls. First, `sc.pp.neighbors(adata, use_rep="X_scVI", n_neighbors=15)` computes neighbors from the scVI embedding. Next, `sc.tl.umap(adata)` produces the UMAP, and `sc.tl.leiden(adata, resolution=1.0)` assigns Leiden clusters. The UMAP is displayed colored by batch and by Leiden cluster.

*Keeping the model.* A trained model can be saved for later use and loaded again. The load call takes the AnnData object along with the path.

```python
model.save("scvi_model/")
model = scvi.model.SCVI.load("scvi_model/", adata=adata)
```